**Decision Guide: Matching a Request to a Skill in the Cypress Plugin for Claude**

The Cypress plugin for Claude comes with six skills: cypress-tap, cypress-explain, cypress-docs, cypress-cloud-mcp, cypress-cloud-cli and cypress-author. This guide takes three of them and shows the kind of request that each one is described as serving.

**Is the goal a new or changed test?** That points to cypress-author. Its work is creating, updating and fixing Cypress tests, and it covers component tests as well as E2E (end-to-end) tests. Phrases named in its description include "create tests", "add tests", "write tests", "update tests", "test this file/component" and "new spec".

**Does the question concern results already recorded in Cypress Cloud?** The skill to consider is cypress-cloud-mcp, which answers questions about recorded Cypress Cloud data by using the Cypress Cloud MCP server tools. Two things need to hold. The MCP tools have to be available, and the user has to be asking about something such as Cypress Cloud runs or a run URL.

**Should the answer come from the official Cypress documentation?** For that purpose there is cypress-docs, which searches docs.cypress.io and cypress.io and extracts Cypress information from them. Its description gives Claude two instructions. Claude is to prefer the LLM markdown found under `/llm/*`, and it is to refuse API or behavior claims that are unverified.

As an illustration, "write tests for this component" is a cypress-author request. Pasting a run URL and asking about that run suits cypress-cloud-mcp, provided that its tools are available. Asking what the official documentation says about a Cypress API is a task for cypress-docs.